A consultant serves three clients whose agents run in three places: one calls Anthropic directly, one goes through AWS and one through Google Cloud. He has copied his lookup script three times and would like to pull the shared parts into one place.

All three scripts call Get Session, the beta Managed Agents endpoint that retrieves a session by ID. The example calls for the Claude API, Claude Platform on AWS and Google Cloud (Anthropic managed) have two headers in common, so those two can live in his shared code:

```bash
-H 'anthropic-version: 2026-10-21' \
-H 'anthropic-beta: managed-agents-2026-04-01'
```

The first is the version header and the second is the beta header. The URL and authentication stay separate per platform: a bearer API key for `api.anthropic.com`, SigV4 signing on Claude Platform on AWS, and a `gcloud` access token on Google Cloud.